Some missing reasoning has nothing to do with how the conversation was edited. On calls to Claude Haiku 5.5, Claude Sonnet 5.6, Claude Sonnet 5.5, Claude Opus 5.6, Claude Opus 5.5, Claude Opus 5, or Claude Fable and Claude Mythos models, a `thinking` block that came from a different account may be left out while the call completes normally and the answer goes ahead without it. Repairing history edits changes nothing here. The Claude API can do this when the producing account is no longer in good standing.